Red squiggles appear under one line of a museum audio-guide project, where Claude writes exhibit scripts. The developer wanted a custom HTTP header on outgoing calls and set it in the client's object initializer:

```csharp
var client = new AnthropicClient { ExtraHeaders = ... };   // doesn't compile
```

That form is rejected by the compiler in the Anthropic C# SDK. Extra headers are set through the client's options, and there are two places to do it. The first is a `ClientOptions` object handed to the constructor, which applies to every request from that client. The second is `WithOptions`, which returns a copy of an existing client and leaves the original unchanged.

```csharp
AnthropicClient client = new(new ClientOptions
{
    ExtraHeaders = new Dictionary<string, string> { ["anthropic-workspace-id"] = "wrkspc_..." },
});

var copy = client.WithOptions(options => options with
{
    ExtraHeaders = new Dictionary<string, string> { ["anthropic-workspace-id"] = "wrkspc_other" },
});
```

The file imports `Anthropic` and `Anthropic.Core`.